**Summary text that arrives late, with no error to explain it**

A thinking panel that filled gradually on Claude Sonnet 5.5 receives each summary from Claude Sonnet 5.6 only after the model has finished reasoning. Nothing has failed: the API reports no error, and the rest of the response is still streamed. The client needs changes that indicate progress and keep it from timing out in the gap. This is how Claude Sonnet 5.6 handles the thinking setting `display: "summarized"`.